Once a first Claude ticket router is sorting support tickets by intent, two needs can come up: further code examples to learn from, and detailed guidance on evals, the tests used to evaluate how well the classifier performs. A single resource covers both for classification work with Claude. It is the classification recipe, found at https://platform.claude.com/cookbook/capabilities-classification-guide.